Under the Anthropic Cyber Defender Program Requirements, version 1.0 (effective November 16, 2026), a Constrained Offering at the Specialized Access tier needs both vulnerability management and misuse logging and monitoring. For the first, the Customer (the organization approved through the Cyber Verification Program) maintains a documented vulnerability management program that covers the offering and is consistent with industry standards. For the second, it logs each Program Model invocation so that it is attributable to the relevant Approved End Customer and individual user, retains those logs for at least 90 days, and monitors the offering continuously for misuse.